A single short recording and a stored archive of many recordings call for different handling when they are transcribed through Zoom. The lone short file fits the synchronous option, known as fast mode. The archive, or any large set of files, fits the asynchronous job-based option, known as batch mode. These are the two processing modes of Zoom AI Services Scribe, according to the `scribe` skill in the Zoom plugin for Claude.